`example-mcp` shows the kind of MCP connector server name that Claude Opus 5.6 takes without any edit: it is short and contains only ASCII letters, digits, hyphens or underscores. Claude Opus 5.6 rejects some other names, and `localhost:8080`, which contains a colon, is one of them. This is a breaking change for code that migrates from Claude Opus 5.5, 5, 4.8, 4.7, 4.6, 4.5 or 4.1, and from Claude Sonnet 5.5 or 5.